Commits that Claude Code's PR Steward pushed and Code Review passed over can still be reviewed on request, by commenting `@claude review` on the pull request. This comes up where the **Skip reviews of Steward's own pushes** switch is on. A passing **Claude Code Review** check doesn't prove that a review ran, so read the check run's title. A skipped push is titled **Code review skipped: PR Steward's own push**.